At a company that builds a tutoring app, one person runs Azure and another administers Claude. The Azure administrator has created an encryption key and granted Anthropic access, and now asks what to put in the handoff message.

To add an Azure Key Vault key as a customer-managed encryption key (CMEK) in Claude Platform or Claude Enterprise, the Claude administrator needs three values from Azure: the vault URI, the key name, and the tenant ID. They go into the **Vault URI**, **Key name** and **Tenant ID** fields of the dialog that **Add key** opens.

The key name is the `--name` given when the key was created. The other two can be read from the vault with the Azure CLI:

```bash
az keyvault show --name <your-vault-name> \
  --query "{uri:properties.vaultUri, tenantId:properties.tenantId}"
```

The dialog also has a **Client ID** field, which stays empty, so the message needs no fourth value.